# Code Review: Compaction in a Ticket Chat Loop

This Python loop lets a support lead work through tickets in a chat. It compacts by hand, replacing the history with a summary, which suits user-driven conversations where the tool runner's automatic `compaction_control` feature is unavailable. `client` is a configured Anthropic SDK client, `MODEL` holds the model ID, and `total_tokens` sums input, output and cache tokens.

```python
COMPACTION_THRESHOLD = 3000
SUMMARY_PROMPT = "Summarize the conversation."

if total_tokens > COMPACTION_THRESHOLD:
    summary_response = client.messages.create(
        model=MODEL,
        max_tokens=4096,
        messages=messages + [{"role": "user", "content": SUMMARY_PROMPT}],
    )
    summary_text = "".join(
        block.text for block in summary_response.content if block.type == "text"
    )
    messages = [{"role": "user", "content": summary_text}]
```

**The use case is sound.** The November 24, 2025 Claude Cookbook tutorial on SDK-based compaction rates ticket processing a perfect fit: the work is sequential and iterative, tickets barely depend on each other, completion summaries matter more than full tool results, and finishing several tickets creates a natural place to compact.

**Raise the threshold.** A value of 3000 is low and meant for demonstrations. Tickets give clear per-item boundaries, which is the condition for starting at an aggressive 5k-10k tokens.

**Make the prompt specific.** Summaries lose information, and a custom prompt is the way to protect critical facts.

```python
COMPACTION_THRESHOLD = 8000
SUMMARY_PROMPT = """Write a continuation summary. For every ticket, keep its ID,
category, priority, team and outcome, and state the current progress.
Wrap your summary in <summary></summary> tags."""
```

**Check the model.** If `MODEL` is Opus 4.6, server-side compaction is recommended, because it handles context management automatically.